**A Claude Science copy made for a different kind of Mac**

A copy of the Claude Science desktop app that was built for the other kind of Mac won't run on your machine. macOS signals the mismatch in one of two ways: a message that the application isn't supported, or a crossed-out app icon. Downloads of the app have ended. Access to the standalone app ended on December 16, 2026 (January 8, 2027 for Enterprise), and Claude Science now lives in Claude.